**Sending traces, metrics, and logs from a Python agent**

Exporting every OpenTelemetry signal from a Python agent built on the Claude Agent SDK takes eight environment variables: the telemetry switch, the beta flag for traces, three exporters set to `otlp`, and the OTLP protocol, endpoint, and authorization header. Collect them in a dict, then hand it to `query` through the `env` field of `ClaudeAgentOptions`.

```python
import asyncio
from claude_agent_sdk import query, ClaudeAgentOptions

OTEL_ENV = {
    "CLAUDE_CODE_ENABLE_TELEMETRY": "1",
    "CLAUDE_CODE_ENHANCED_TELEMETRY_BETA": "1",  # traces (beta) only
    "OTEL_METRICS_EXPORTER": "otlp",
    "OTEL_LOGS_EXPORTER": "otlp",
    "OTEL_TRACES_EXPORTER": "otlp",
    "OTEL_EXPORTER_OTLP_PROTOCOL": "http/protobuf",
    "OTEL_EXPORTER_OTLP_ENDPOINT": "https://collector.example.com:4318",
    "OTEL_EXPORTER_OTLP_HEADERS": "Authorization=Bearer your-token",
}


async def main():
    async for message in query(
        prompt="List the files in this directory",
        options=ClaudeAgentOptions(env=OTEL_ENV),
    ):
        print(message)


asyncio.run(main())
```